Code with Claude: Extended San Francisco (May 7, 2026) was the second of two Anthropic events in San Francisco, and Anthropic gave it a different role from the main Code with Claude event. The company put the contrast in two sentences: "Code with Claude is where you hear what's new. Extended is where you see it in the wild."